A platform engineer is designing a chat-based analytics bot and must decide whether to bake its instruction files into the release image or load them fresh. Baking them in looks simpler.

Anthropic's data team chose the other route for its Slack analytics agent, built on Claude Tag, and in August 2026 called it the single most important architectural decision it made. The team treats skill files, the markdown instructions that teach Claude its conventions, as served content that is refreshed continuously, not shipped once and forgotten. In Anthropic's deployment, Claude Tag's runtime mounts the data repo's `skills/` directory and re-reads it on every conversation. The skills are plain markdown on disk, and the agent reads them as it would any project file. The team's reason is that data models can change several times a day.